Priya runs an online shop that sells ceramic planters. One morning she finds that several of her products have been rejected by Google, and others no longer appear in the unpaid listings. She has downloaded her reports but cannot tell which problem to tackle first.

A plugin in the Claude marketplace on claude.com, named Google Merchant Center - Automations.app, is described as covering this kind of work. According to its listing, it audits product feeds, diagnoses disapprovals and missing free-listing visibility, and prioritizes catalog, shipping and promotion fixes. Priya's rejected products fall under disapprovals, her vanished unpaid listings fall under free-listing visibility, and her question about order is a matter of prioritizing fixes.

The listing names two inputs: Merchant Center exports or authorized read-only reports. The files Priya exported from Merchant Center match the first of these.